The Zoom plugin's Meeting SDK Linux runbook, in Anthropic's knowledge-work-plugins repository, lists the required credentials in its second step, "Confirm Required Credentials". They are the Meeting SDK app credentials (Client ID and Secret), a Meeting SDK signature/JWT generated by the backend, and the meeting identifiers, meaning `meetingNumber` and the password. A ZAK is also listed, but conditionally: it is for host start flows, when needed.